**How long should I pause between the last session ending and stopping sandboxes? Self-hosted Claude Managed Agents, Docker Compose, egress gateway in use.**

Wait 1 minute longer than the `CMA_SANDBOX_MAX_IDLE` value in the old release's `.env` file. With the default, the total wait is 2 minutes. That pause lets idle sandboxes save their memory store files before the upgrade.

Next, go to the old Compose directory and stop the sandboxes. The base command is `docker compose stop sandbox`, and because you use the egress gateway, you add `cma-egress`:

```bash
docker compose stop sandbox cma-egress
```

Everything else in the stack stays up for now, because the backup that comes next needs the stack's database.